An analyst divides reported cost by reported tokens and finds that one tier of Claude API traffic appears to be free. That result is not a real rate. In the Usage and Cost Analytics API, one service tier shows zero token cost, and its rows must stay out of any rate computed from `GET /v1/organizations/analytics/cost` and `GET /v1/organizations/analytics/usage`. The tier in question is `priority`.